A prompt of exactly 100,000 tokens still qualifies for the lower rates of $0.10 per million base input tokens and $0.50 per million output tokens, while anything longer is priced at $0.50 and $2.50. That threshold belongs to Claude Haiku 5.5, which has two price tiers set by prompt size. Even its upper tier is half the price of Claude Haiku 4.5, whose single listed tier is $1 input and $5 output per million tokens in US dollars.